**Why a tool's icon may be missing from `tools/list`**

When a per-tool `icons` list never reaches Claude, the MCP TypeScript SDK version may be the reason. A project built on the MCP Apps quickstart runs version 1 (`@modelcontextprotocol/sdk`), where neither `registerTool` nor `registerAppTool` passes the field along. Staying on that version means writing the `tools/list` answer by hand or accepting one shared icon from `serverInfo`. The package that does forward tool icons, via `registerTool` and, in JavaScript, via `registerAppTool`, is version 2: `@modelcontextprotocol/server`.